In Anthropic's small-business plugin, the ap-processor skill does not count a missing purchase order (PO) as an exception when it matches vendor bills. Its reasoning is that many small businesses do not issue POs, so having none is the normal state for a lot of the bills it handles. Claude is told to note the absence and move on. One condition changes this: a missing PO is treated as a problem when the owner has said they require POs above a dollar threshold.